Organization settings > Claude in Chrome, at claude.ai/admin-settings/browser-extension, is the admin page where a Team or Enterprise owner switches the Claude in Chrome browser extension on or off. Turning it off there stops members from starting a task in Claude Desktop that then carries out work in the browser through the extension. The steps are to sign in to Claude with an Owner account, open that page, and toggle the extension off. This disables the extension entirely for the organization, not only the desktop-to-browser option.